Kenji builds internal tools for a furniture wholesaler. The purchasing team wants suppliers and freight carriers, people outside the company, kept up to date in Zoom Phone by a nightly sync from their vendor spreadsheet.

The sync would work with the External Contacts endpoints. The oauth skill of the Zoom plugin for Claude has a granular scopes reference that names the OAuth permission string, or scope, for each one. Five scopes apply, and each takes an `:admin` or `:master` suffix:

- `phone:read:list_external_contacts` to list contacts
- `phone:read:external_contact` to get contact details
- `phone:write:external_contact` to add one
- `phone:update:external_contact` to update one
- `phone:delete:external_contact` to delete one

Only the listing scope uses the plural with a `list_` prefix. Adding and updating are separate actions, so a sync that creates new suppliers and edits existing ones needs both, such as `phone:write:external_contact:admin` and `phone:update:external_contact:admin`.